Code that reads a project's tags from the Claude Admin API can't assume every tag key will appear, because keys without a value for that project are left out. It may also meet keys that have been archived, and an untagged project gives an empty object. All of this describes the `tags` map returned by Get Project Tags, in beta for eligible Claude Enterprise organizations.